**`display: "updates"` with adaptive thinking on Claude Sonnet 5.5**

Setting the thinking `display` field to `"updates"` makes Claude Sonnet 5.5, under adaptive thinking, return a summary of each progress note it writes between tool calls. The setting is a beta, so the request must also carry this header:

```text
anthropic-beta: thinking-display-updates-2026-08-18
```

The field is spelled `display_` in the Ruby SDK and `Display` in the C# and Go SDKs. Once both pieces are in place, the client renders every `thinking` block that has text.